The testing trap in prompt development for Claude is checking a prompt only once, or only a few times with a tweak for a corner case or two. It is common among engineers, and under-testing comes naturally even when the prompt is meant for a serious application. The cause is input selection: engineers tend to try inputs that seem obvious to them, while real users interact with prompts in ways nobody anticipated.